# Worked example: a rep's first session with the Common Room plugin

Consider a sales rep who wants Claude to help with account research and meeting preparation through the Common Room plugin, a partner-built plugin in the anthropics/knowledge-work-plugins repository.

The rep begins in Cowork settings and verifies that the Common Room MCP server, the plugin's main source of data, is connected and authenticated. Next comes a choice: whether to connect a calendar MCP server. The plugin does not require one, but the rep adds it, because it turns on automatic meeting lookup for call prep and weekly briefings. The last of the three setup steps is installing the plugin, which makes all of its skills and commands available immediately.

A first request might be "Research [company]", which triggers the `account-research` skill. Like all of the plugin's skills that scope to a user's territory, it fetches an object named `Me` from Common Room automatically. That object supplies the rep's profile, role and "My Segments", so queries default to the rep's own territory. The file `references/me-context.md` documents this behavior.

The rep then says "prepare my week", a trigger phrase for `weekly-prep-brief`. With the calendar connected in the optional step, the skill can find the meetings itself. Without that connection, it would ask the rep for the meeting details.

How closely the recommendations fit the rep's business depends on company context. When that context is available, the plugin's skills adapt their recommendations to the rep's product and ICP, meaning ideal customer profile. Details on this are in `references/my-company-context.md`.